Tomasz's backend team asks Claude questions about their database in a Slack channel. Claude's workspace has no database client, so every thread opens with someone pasting the same installation instructions and the same few settings.

Claude Tag, which is Claude working in Slack, runs every channel session in a sandbox that starts with a standard set of tools. When a channel's work needs something that sandbox doesn't have, the fix is to give the channel an environment. That covers a language runtime, a database client, a set of environment variables, or broader web access. For Tomasz, the client goes in the environment's setup script, so it's on disk before Claude starts work, and the shared settings become environment variables. A database password doesn't belong there: credentials go in a connector. An Owner creates the environment and chooses it on the channel.